`web_fetch` and `web_search` are the two web tools in `agent_toolset_20260401`, the agent toolset of Claude Managed Agents. Each is switched on or off by the `enabled` value in its entry under `configs`, the toolset's list of per-tool settings. Set `enabled: true` only when the job as described needs the web. A general-purpose or open-ended agent keeps both tools off, as in this Ruby SDK hash for the `tools` array of the beta method `client.beta.agents.create`:

```ruby
{
  type: "agent_toolset_20260401",
  default_config: {permission_policy: {type: "auto"}},
  configs: [
    {name: "web_fetch", enabled: false},
    {name: "web_search", enabled: false}
  ]
}
```